**Q: Where does the transcribed text actually show up in the Zoom Video SDK for Web, and what comes with it?**

It arrives through the `caption-message` event, which you subscribe to with `client.on`. According to the transcription guide in the partner-built Zoom plugin for Claude, the payload carries eight fields. `msgId` identifies the message and `text` is the transcribed text. `userId` and `displayName` identify the speaker. `source` is either 'caption' or 'translation', `language` is a language code, `done` marks the result as final (true) or interim (false), and `timestamp` is a Unix timestamp.

```javascript
client.on('caption-message', (payload) => {
  const {
    msgId, text, userId, displayName,
    source, language, done, timestamp,
  } = payload;
});
```